"Agent loop" names the repeated exchange between Claude and an application using the computer use toolset (`computer_toolset_20260801`) in the Messages API. No user input occurs between rounds. The application runs the requested tool calls and sends back the results, and Claude analyzes them. If more actions are needed, the next response again has a `stop_reason` of `tool_use` and the application runs the new calls. When the task is complete, Claude returns a text response to the user instead.